**Why token usage changes with Claude Opus 4.7**

Anthropic traced shifts in Claude Opus 4.7's token usage to two changes. The first is an updated tokenizer, the component that splits text into tokens. The second is behavioral: Opus 4.7 is inclined to think more at higher effort levels, and especially so on later turns in longer sessions. Because of these changes, a team replacing Opus 4.6 may need to adjust its prompts and harnesses to reach the best performance.

The shape of a session also matters. Anthropic's April 16, 2026 guidance for Claude Code distinguishes autonomous, asynchronous coding agents, which have a single user turn, from interactive, synchronous agents, which have several. Token usage and behavior can differ between the two. In the interactive case Opus 4.7 reasons more after user turns. That extra reasoning improves coherence, instruction following and coding quality across long sessions, and it also tends to consume more tokens.

One practical consequence is that every user turn carries reasoning overhead. Anthropic therefore advises lowering the number of required interactions, both by batching questions and by giving the model enough context to continue. For knowing when work has finished, it suggests asking Claude to play a sound on completion, since Claude can create hook-based notifications of its own.

The rate of thinking can also be steered directly through the prompt. To get less, Anthropic suggests something like: "Prioritize responding quickly rather than thinking deeply. When in doubt, respond directly." This saves tokens, at the possible cost of some accuracy on harder steps. To get more, it suggests something like: "Think carefully and step-by-step before responding; this problem is harder than it looks."